**Q: My understanding is that QuickDesign's one-command "generate plus captions" option was only on the roadmap. Correct?**

Yes, as of when the QuickDesign skill's auto-subtitle reference (anthropics/claude-plugins-community) was written. It described an `--auto-subtitle <style>` flag for `quickdesign video generate` and marked it "planned — not yet shipped at time of writing." The flag was meant to chain the subtitle step automatically after the final concat, the point where segments are joined, so that a single command would yield a full UGC (user-generated content) ad with captions. A companion flag, `--no-auto-subtitle`, was to let users opt out. The default flow at that time was two steps: generate the video without captions, then run `quickdesign video subtitle` on the final file.